A founder without an accounting background has a draft explaining why last quarter's costs differed from plan, produced with the variance-analysis skill in Anthropic's finance plugin (repository anthropics/knowledge-work-plugins). The investor update is due tonight, and he wonders whether he can paste the explanation in as it stands.

The skill answers this in a notice near its top: "This skill assists with variance analysis workflows but does not provide financial advice. All analyses should be reviewed by qualified financial professionals before use in reporting."

Two limits follow. First, the skill's role is to help with the workflow of breaking the difference between actual and planned figures into drivers, and its output is not financial advice. Second, the review requirement covers all analyses, not only the large or surprising ones. The founder should therefore send the draft to a qualified financial professional and put it in the update only after that review.